**Q: Mythos 5 scans in Claude Security: that's a separate paid add-on, right?**

No. Anthropic said that Claude Security scans with Claude Mythos 5 are billed as standard token usage under the customer's existing plan, with no separate add-on. Claude Security is Anthropic's product that scans codebases for vulnerabilities and suggests patches for human review. Its scans began running on Claude Mythos 5 on August 21, 2026. On that date, Claude Security was in public beta for Claude Enterprise customers, so the Mythos 5 scans were offered to organizations on Claude Enterprise plans.